Usage of Claude for Foundation Models is charged at standard API pricing to the Anthropic account of the organization behind the app. This beta Swift package makes Claude available through Apple's Foundation Models framework, and its requests are made to the Claude API. One billing condition follows: the organization must have either a credit balance available or a billing method that is active.